Whenever a publishing house's developer overrides one thing about Claude in a Slack channel, she copies the other five values down from the workspace as well, afraid that a partial override would drop them. The copies go stale when the workspace changes.

The Claude Tag API (beta, Claude Enterprise organizations only) makes this unnecessary, because each setting is inherited on its own. Suppose the workspace stores `enabled` as `false` and `model` as `opus`. She sends this to Update Slack Channel for the editing team's channel:

```json
{"settings": {"enabled": true}}
```

Claude is now on in that channel, although the workspace turns it off, and the channel still inherits the workspace's model. Sending `"model": null` clears an earlier copy. One setting never comes from the workspace: `reply_mode` uses only the channel's own value.